A newly hired nonprofit program coordinator needs to know where a grant proposal stands. He does not know which meeting covered it, which chat thread continued the discussion, or what the relevant document is called.

With Zoom Agentic Search, the enterprise search product powered by Claude and sold on the Claude Marketplace, he can phrase the need in ordinary language. He types a natural-language question in Claude, such as "Where did we land on the grant proposal timeline?" The product returns a synthesized response, meaning a single answer that pulls material together, drawn from his meetings, notes, chat threads and documents. The Marketplace listing names this capability "Ask in plain language."